An application that displays both Claude's commentary and its actions during a code execution run on the Claude API finds them mixed together in one response, because text and tool blocks are interleaved. The explanation that Claude writes arrives in blocks of type `text`. The record of what Claude is doing with the code execution tool, which runs on Anthropic's infrastructure, arrives in blocks of type `server_tool_use`.